**Decision Guide: Choosing Work to Turn into a Meridian Connector for Xero Checklist**

In Meridian Connector for Xero, a checklist is a firm's procedure in reusable form. The connector's listing in the Claude plugin marketplace says an agent carries out the checklist's steps in the client's books. Three questions help a firm compare its work with what the listing describes.

**Is the work one of the named examples?** The listing gives four: month-end close, books review, new client onboarding and weekly accounts payable. These are examples and do not set a limit. For a deliverable outside the four, the listing says a firm can build a checklist of its own.

**Which records does the procedure involve?** For work that touches contacts, items, quotes, purchasing or attachments, these tool names appear on the listing:

- When the procedure involves contacts, the tools are `create-contact`, `create-contact-group` and `add-contact-group-contacts`.
- When it involves items or quotes, the tools are `create-item` and `create-quote`.
- When it involves purchase orders, the tools are `create-purchase-order` and `download-purchase-order-pdf`.
- When it involves attached files, the tools are `create-attachment-upload` and `download-attachment`.

The connector also lists tools for invoices, credit notes, payments, the ledger and fixed assets.

**Which parts stay with the accounting team?** By the listing's account, handing the steps to an agent lets the team concentrate on reviewing the work, resolving exceptions and advising clients.